Skills are instruction packages that teach Claude, Anthropic's AI assistant, specialized workflows. They include two kinds. Built-in skills cover document creation, and custom skills are ones that users create themselves. Skills belong with Projects and artifacts among the Claude features for organizing work, and their particular job is to supply the instructions for a workflow.